# Questions from a developer typing Claude API beta Messages responses

These came up while writing TypeScript types by hand for JSON returned by the beta `POST /v1/messages` endpoint.

**Can the text editor and tool search errors share one code type?**
Partly. A `tool_search_tool_result_error` allows four codes, and a `text_editor_code_execution_tool_result_error` allows the same four plus `file_not_found`. In both, `error_message` is a string or null.

```typescript
type SearchCode = "invalid_tool_input" | "unavailable"
  | "too_many_requests" | "execution_time_exceeded";
type EditorCode = SearchCode | "file_not_found";
```

**What does a `container_upload` block need?**
It models a file uploaded to the container and identifies that file with a `file_id` string.

```typescript
type ContainerUpload = { type: "container_upload"; file_id: string };
```

**Which fields belong to a custom tool definition inside a compaction block?**
A `compaction` block summarizes earlier messages, and under the compact-2026-09-04 beta its `tool_changes` may hold a `tool_definition`. When the definition is a custom tool, only `name` and `input_schema` are non-optional. The schema describes the `input` that the tool accepts and the model produces.

```typescript
type CustomTool = {
  name: string;
  input_schema: {
    type: "object";
    properties?: Record<string, unknown> | null;
    required?: string[] | null;
  };
  type?: "custom" | null;
  description?: string;
  allowed_callers?: ("direct" | "code_execution_20250825"
    | "code_execution_20260120" | "code_execution_20260521")[];
  defer_loading?: boolean;
  eager_input_streaming?: boolean | null;
  input_examples?: Record<string, unknown>[];
  strict?: boolean;
};
```

**Which of those optional top-level fields accept null?**
Two do: `type` and `eager_input_streaming`. Within `input_schema`, both `properties` and `required` may be missing or null, while `type` is always `"object"`.